For weeks, Ingrid has reconstructed the history of jobs on her engineering team's self-hosted agent setup by pasting worker log lines into a spreadsheet. She wants to see, for any one job, how far along it got.

The Claude API's beta Get Work Item endpoint returns the job's record directly. Calling `GET /v1/environments/{environment_id}/work/{work_id}` with a Claude API key retrieves a work item, a unit of work in a self-hosted environment. The example response includes six lifecycle fields:

- `created_at`
- `acknowledged_at`
- `started_at`
- `latest_heartbeat_at`
- `stop_requested_at`
- `stopped_at`

Ingrid can use these names as her spreadsheet columns, alongside `state`, which is `"queued"` in the example. Example requests send `anthropic-beta: managed-agents-2026-04-01`. The environment key and the work item's `secret` won't authenticate this call.